# Design note: sharing or relocating Claude Code's `~/.claude` directory

**Proposal.** Several containers would share one `~/.claude` directory so that they have the same Claude Code configuration. An alternative is to set the `CLAUDE_CONFIG_DIR` environment variable, which keeps personal settings, session history and plugins in a different directory.

**More than configuration lives there.** Claude Code also writes session data into `~/.claude`, in plaintext. Whatever passes through a tool, whether file contents, command output or pasted text, is written to a transcript on disk. Attachments arrive there too: a file sent from the web or mobile app, or a photo sent from the mobile app, to a Remote Control session is stored in `uploads/<session>/` until the `cleanupPeriodDays` retention period (default 30 days) passes. Cloud sessions are different, because their attachments are saved in the session's own cloud environment and not on the machine.

**Session detection is incomplete across containers.** The `sessions/` directory has small files for every running session, one of which detects concurrent sessions and crashes. Each file is removed when its session exits. From these files Claude Code can't tell whether a session on another machine or in another container is running, so with a shared directory a running session can be missing from:

```
claude agents --json
```

A script that needs a full list of sessions across containers should not depend on that output.

**Relocation has an exception.** Per-session logs from `claude remote-control` go to `child-logs/`, and that directory stays in `~/.claude` even with `CLAUDE_CONFIG_DIR` set. Debug logs are separate: they go to `debug/` while debug logging is on, for example after starting with `--debug` or running `/debug`. Both kinds are deleted after `cleanupPeriodDays`.